Priya maintains her company's shared HTTP wrapper for the Claude API, which only forwards headers on an approved list. A teammate now wants to fetch a tunnel's certificates through it, and she needs to know what to allow.

The List Tunnel Certificates endpoint, `GET /v1/tunnels/{tunnel_id}/certificates`, accepts three Anthropic headers. `anthropic-version` is a string, for example `2026-10-21`. `anthropic-beta` is an array of AnthropicBeta values, which name beta features. `anthropic-workspace-id` is an optional string.

Although the header list marks `anthropic-beta` as optional, the Tunnels API requires it to include `mcp-tunnels-2026-06-22`, so Priya has the wrapper add that value to tunnel calls. She also forwards the `Authorization: Bearer` header that carries the API key. The Tunnels API is in research preview and may change without a deprecation period.